**Pre-launch checklist for a product built on the Claude API**

Work through these items before opening a Claude-powered feature to a large audience.

- [ ] **Account for the retries that already happen.** The Anthropic SDKs resend requests that fail with a 429 or a 5xx status, lengthening the wait each time (exponential backoff). The default is `max_retries=2`. Confirm that the team knows this before anyone adds another retry layer, and note that these retries cannot overcome a 429 caused by the usage tier's monthly spend cap, which lasts until access resumes.
- [ ] **Capture quota information on every 429.** Record the response headers that match `anthropic-ratelimit-*-limit`, which give the limits, together with those that match `anthropic-ratelimit-*-remaining`, which give the quota still available.
- [ ] **Put a queue between users and the API.** Request queuing is one of the recommended responses to 529 Overloaded errors, which come from high API demand or from service capacity being reached.
- [ ] **Move flexible work away from bursts.** Jobs with no fixed deadline, such as re-tagging an old product catalog, can be spread over time. This also helps with 529s and complements backoff.
- [ ] **Decide whether a second model is acceptable.** Switching to a different model is another way around 529 responses, and Haiku is often less loaded. Agree in advance on which features may switch.
- [ ] **Bookmark the status page.** A 500 Internal Server Error is retried with backoff first. If 500s are persistent, the place to look is status.anthropic.com, so add that address to the launch-day notes.